# Code review: compaction logic in a Python report-writing agent

This review covers a change that adds server-side compaction to an agent on the Claude API. Server-side compaction is a beta feature in which Claude summarizes the conversation and returns the summary in a compaction block that replaces the old messages.

**Comment 1: the trigger fires too late.** The change asks for a summary only after the API returns an error saying the conversation is too big. Claude has to read the whole conversation to summarize it, so the request must go out while there is still room. Choose a token limit well below the context window, and ask for the summary once the conversation's token total passes it.

**Comment 2: the summary request drops context.** The submitted call omits `system` and `tools` and passes only the most recent messages. A summary request should be one extra request with the full conversation and the same system prompt and tools as the agent's other requests, which tell Claude what the agent is working on. Suggested replacement:

```python
summary = client.beta.messages.create(
    model="claude-opus-5-5",
    max_tokens=16000,
    betas=["compact-2026-09-04"],
    system=system,
    tools=tools,
    messages=history,
    compaction={"type": "summarize"},
)
```

Here `history` is the whole conversation, `compaction={"type": "summarize"}` asks for the summary, and `compact-2026-09-04` is the beta header that enables the feature.

**Comment 3: the block is edited before reuse.** A helper function rewrites the summary text to shorten it before adding the block to the new history. Remove that helper. The compaction block includes a signature, and the API rejects a block that has been changed. Once `stop_reason` is confirmed as `"compaction"`, pass `summary.content` back exactly as it arrived.